Two esports teams dispute a forfeit, and the tournament's rules bot says the late team loses the round. Players reply with one question: "Where does it say that?" The developer has no way to show which rule produced the ruling, and organizers end up rereading the whole rulebook by hand.

The citations feature of the Claude API addresses this. The developer includes the rulebook as a document in a Messages API request and sets `citations.enabled=true` on it. Claude then answers with the exact passages that support each claim, along with their locations in the document. Organizers can verify a ruling by reading the cited rule, and the bot can display that passage to players beside its answer. The rulebook may be a PDF, plain text or custom content document, and all active Claude models support the feature.